Get Chat Project Usage is an endpoint in the Claude API's beta organization analytics API. It is called with the HTTP GET method at this path:

```
GET /v1/organizations/analytics/apps/chat/projects
```

The endpoint returns activity broken down by chat project for a given day. Its results use cursor-based pagination, which means they are read page by page with a cursor marking the position in the result set.